An application can receive Claude's response as a series of events and handle each one as it comes in. The Anthropic TypeScript SDK delivers these over Server-Sent Events (SSE), and a `for await` loop consumes them:

```typescript
const client = new Anthropic();

const stream = await client.messages.create({
  model: "claude-opus-5-6",
  max_tokens: 1024,
  messages: [{ role: "user", content: "Say hello there!" }],
  stream: true
});
for await (const messageStreamEvent of stream) {
  console.log(messageStreamEvent.type);
}
```

Every event is identified by its `type` field. The setting that turns this mode on is `stream: true` in the request parameters.